About $0.17 USD per task bought roughly 97% of tasks solved for Claude Opus 5.5 on a SWE-bench Pro coding subset, against $0.29 and 95.3% when the Claude API effort parameter stayed at `high` throughout. The cheaper figure came from a first pass at `low` effort with a second attempt at `high` for the 13% that failed. A `medium` first pass reached about 97% at about $0.24. Both lower prices include the money spent on unsuccessful first tries. This is the re-run-failures-at-higher-effort policy.